A developer who wants to deploy an agent directly through the Claude API sends a `POST` request to `https://api.anthropic.com/v1/deployments`. The reference example authenticates with `Authorization: Bearer $ANTHROPIC_API_KEY`, declares its body with `Content-Type: application/json`, sets `anthropic-version: 2026-10-21`, and names the beta with `anthropic-beta: managed-agents-2026-04-01`. That path and method make up the Create Deployment operation, which is part of Managed Agents and is in beta.